Developer > Export Configuration Template is a command that Claude Desktop v5.11492.0 added on 2026-11-12. It exports policy templates in two formats, ADMX and Profile Manifest. The templates can cover the settings of standard Claude Desktop, the settings for third-party inference, or both sets together, so it serves standard and third-party deployments alike.